**Briefing: finding, adapting, and sharing assets with Adobe for Claude**

Adobe for Claude is the Adobe plugin offered in the Claude marketplace. Two of its key capabilities, and many of its listed tool names, concern assets.

**Finding and managing content.** Under "Search, organize, and summarize content", the plugin finds Creative Cloud assets, summarizes documents, and manages files. All three are done directly from the Claude conversation.

**Preparing assets for channels.** Under "Adapt assets for different channels", images are resized and cropped for social platforms and for other formats. Downloading and sharing the finished assets comes afterward.

**Asset tools.** The marketplace listing includes fifteen tools whose names begin with `asset_`. In alphabetical order they are:

```
asset_add_file
asset_add_file_check_status
asset_copy_assets
asset_create_folders
asset_finalize_file_upload
asset_get_presigned_urls
asset_initialize_file_upload
asset_inline_preview
asset_invite_collaborators
asset_license_and_download_stock
asset_list_collaborators
asset_migrate_guest_storage
asset_preview_file
asset_search
asset_share_link
```

Two of these names refer to previews, two to file uploads, two to adding a file, and two to collaborators. Search, share links, presigned URLs, folders, copying, stock licensing, and guest storage each appear in one name.

**A sample request.** A shop owner could ask Claude to find a product image among their Creative Cloud assets and then have it cropped and resized for a social platform. The search draws on the first capability and the resizing on the second, and the owner can download or share the result.